Priya works on the backend of a monorepo and always opens her terminal in `packages/api/` before running `claude`. One morning she asks Claude Code to rename a field in a shared type that both the `api` and `web` packages import. The change has to happen in `packages/shared/` and `packages/web/` too, and those folders sit outside the place she launched from.

A Claude Code session started from `packages/api/` can read and write the files within that directory. A change that crosses into sibling packages needs an explicit grant of access to each sibling. Priya can make the grant at launch with the `--add-dir` flag, or list the siblings in the `additionalDirectories` setting under `permissions` in `packages/api/.claude/settings.json`:

```json
{
  "permissions": {
    "additionalDirectories": ["../shared", "../web"]
  }
}
```

With both siblings listed, Claude can edit the shared type and the web code that imports it.